Over six months, Yuki's one Claude Code shortcut for her e-commerce team has swollen to lint, build, deploy and write release notes. She has also only ever tried it on her own machine with the same input.

Two best practices from plugin-features-reference.md, the command-development reference in Anthropic's plugin-dev plugin, speak to this. The first is to keep plugin commands focused: one clear purpose per command, complex logic delegated to scripts, and agents used for multi-step workflows. Delegating looks like this line from the reference, where `` !` `` executes bash and `${CLAUDE_PLUGIN_ROOT}` resolves to the plugin directory's absolute path:

```markdown
Build: !`bash ${CLAUDE_PLUGIN_ROOT}/scripts/build.sh`
```

The second is to test across installations. That means verifying that paths work everywhere, testing with different arguments and validating error cases. For Yuki, this translates into splitting the command by purpose and trying each result on teammates' installations, bad inputs included.